# Sequence of the webinar "How to ship and scale agents with Claude Managed Agents"

Anthropic offers this webinar on demand. Its featured speakers are Isabella He of Applied AI at Anthropic and Eric Liu, Product Manager at Notion. For a participant, it unfolds in three stages.

**Before the session: preparation.** Participants are asked to clone the workshop repository from cwc26.short.gy/workshops and then move into the repo for this particular session:

```
cd cwc-workshops/ship-your-first-managed-agent
```

They should also have an Anthropic API key ready to use.

**First part of the session: the build.** The format is a hands-on workshop, so each participant builds live on their own laptop. What they build and ship is a working incident-investigator agent on Anthropic's Managed Agents platform. The stated lesson is how to build and ship a production-grade agent with the three core resources of Managed Agents, which are agent, environment and session.

**After the build: the Notion demo.** Eric Liu shows how Notion used Claude Managed Agents to build External Agents. In External Agents, Claude contributes its coding and file-editing strengths, while Notion serves as the place where teams collaborate.

The webinar thus involves two separate uses of the same platform. The incident investigator is the one that participants make themselves, and External Agents is the one that Notion made and that Liu demonstrates.